Working out what someone changed in a Claude Tag domain entry takes two Activity Feed events. Start with the `ccr_agent_proxy_rule_created` or `ccr_agent_proxy_rule_updated` event in question, which holds the state after the change. Then look back for the preceding event about that same entry and compare their fields, for example `hosts` against `hosts`. The value to match on is `rule_id`. The Claude Tag API is in beta for Claude Enterprise organizations only, and the feed records changes while the Compliance API is on.